`sc.pp.calculate_qc_metrics(adata, inplace=True)` is the scanpy call that computes quality-control metrics in the PeakVI reference of the scvi-tools skill, part of Anthropic's Bio-Research plugin. On scATAC-seq data, two of its output columns carry names that do not match their content: `n_genes_by_counts` holds peaks per cell, and `total_counts` holds fragments per cell. The reference therefore copies them into columns with ATAC-specific names.

```python
sc.pp.calculate_qc_metrics(adata, inplace=True)

adata.obs['n_peaks'] = adata.obs['n_genes_by_counts']
adata.obs['total_fragments'] = adata.obs['total_counts']
```